`gke.dns` is a value in `cma-values.yaml`, the sandboxes chart's values file for self-hosted Claude Managed Agents, that you add for two DNS setups on Google Kubernetes Engine. For Cloud DNS for GKE, which Autopilot clusters use, add `gke: {dns: cloudDns}`. For NodeLocal DNSCache, add `gke: {dns: nodeLocalCache, kubeDnsUpstreamIP: <address>}` and fill in the address that this command prints:

```bash
kubectl -n kube-system get svc kube-dns-upstream -o jsonpath='{.spec.clusterIP}'
```